A laundry-pickup service is retiring its self-hosted trace collector in favor of a managed one at another hostname. The developer plans to paste the new address into the Claude Console and leave every other field alone.

That edit needs two more steps. The setting is an OpenTelemetry destination, which tells the Claude API where to send spans and how to authenticate. When you change the host of its **OTLP endpoint URL**:

* Enter the header values again, such as the `authorization` value that the endpoint expects.
* If the destination has a **Traces endpoint URL**, give it the same new host, or clear that field.

Have the header values ready before starting. Open https://platform.claude.com/settings/opentelemetry while the **Workspace** filter shows **All**, click the destination, make the changes, and click **Save**. The **Delivery** column then reports how deliveries to the new host go, up to a minute late.